For a car-rental company, each agent session produces a cleaning rota for one depot. The developer wants just that session's files, and assumes that calling a beta method in the SDK sends whichever beta header is needed.

For this call the assumption is wrong. The Files API list is filtered to a Claude Managed Agents (beta) session with the `scope_id` parameter, and that filter requires the `managed-agents-2026-04-01` header. `client.beta.files` does not add it, so the TypeScript call passes it explicitly:

```ts
client.beta.files.list({
  scope_id: session.id,
  betas: ["managed-agents-2026-04-01"],
})
```

Over raw HTTP, the equivalent is the query parameter `?scope_id=<session_id>` together with this request header:

```
anthropic-beta: managed-agents-2026-04-01
```

SDK support for `scope_id` starts at `@anthropic-ai/sdk` 0.88.0 and `anthropic` (Python) 0.92.0. The session ID goes in exactly as `sessions.create()` returned it.